**Finding out how a plugin's install command ran**

Mateus runs release automation for a game studio. One Claude Code plugin he installs comes from a marketplace entry that runs a command to install it, which is called a `command` source. When something goes wrong, he scrolls through logs to guess whether that command crashed or merely printed warnings.

The result object from `claude plugin install --json` answers this in two fields, both of which need Claude Code v2.1.330 or later:

- `commandPrinted` is `true` when the install succeeded and the source's command wrote to stderr.
- `commandFailed` is `true` when the source's command exited with an error, was killed by a signal, or timed out.

Mateus can read both from the last line of stdout. He can flag a `commandPrinted` run for a look at the output and treat a `commandFailed` run as a problem with the source's command.